**Direct `search_result` blocks as a development aid**

Direct `search_result` blocks, written into a user message instead of coming from a tool, are useful for testing and development in the Claude Messages API. A `search_result` block packages text with a `source` and `title` so that answers can cite it. Because no tool definition or tool call is involved, a single request with `citations.enabled` set to `true` is enough to get `search_result_location` citations to inspect. Managed Agents lacks this option, as it accepts these blocks only in tool results.